# Review comments on a TypeScript agent definition for Claude Managed Agents

A pull request adds a coordinating agent using the TypeScript SDK's `beta` namespace:

```ts
const agent = await client.beta.agents.create({
  model: "claude-opus-5-6",
  description: longInstructions, // about 6,000 characters
  metadata: { owner: "platform-team", notes: releaseNotes }, // notes: about 900 characters
});
```

**Missing `name` (blocking).** `agents.create()` has two required fields, `name` and `model`. Please add a human-readable name between 1 and 256 characters.

**`model` is fine as written.** A bare model ID string is valid. The pull request text mentions tuning effort later. For that, switch to the object form, which takes `id`, `speed`, `effort` and `inference_geo`.

**Instructions are in the wrong field (blocking).** `description` describes the agent and stops at 2048 characters, so 6,000 will not fit. Text that defines the agent's behavior belongs in `system`, the optional system prompt, which holds up to 100K characters.

**A `metadata` value is too long (blocking).** An agent's metadata allows 16 key-value pairs, with keys up to 64 characters and values up to 512. The `notes` value exceeds that.

**Delegation is not configured.** The agent is meant to pass work to other agents, which is the job of the optional `multiagent` field: `{type: "multiagent_20261001", subagents: {type: "enabled", predefined_agents: [...]}, workflows: {type: "enabled"}}`. It lists the roster the agent may delegate to and covers dynamic workflows, which stay on unless disabled. Workflow runs also call for their line in the system prompt.

The blocking items are resolved by this version:

```ts
const agent = await client.beta.agents.create({
  name: "Release Coordinator",
  model: "claude-opus-5-6",
  system: longInstructions,
  description: "Coordinates release tasks.",
  metadata: { owner: "platform-team" },
});
```